**The dollar figure available to a Claude Code status line**

A dollar amount in a Claude Code status line, such as the one printed after 💰 in the cost-tracking example scripts, is an estimated session cost and should be read as an estimate. The status line is the bar at the bottom of Claude Code that displays what a configured script prints. The script gets the amount, in US dollars, from the session JSON on stdin, under the field `cost.total_cost_usd`. In Node.js, where `data` is the parsed JSON:

```javascript
const cost = data.cost?.total_cost_usd || 0;
console.log(`$${cost.toFixed(2)}`);
```